**First week as admin of our self-hosted Managed Agents console, and risk detection shows "Last check didn't finish". What's step one?**

Try again. Click **Run check**, or wait for the next check. The same first step applies when the page says "Failed".

Consider whether the server went down recently, because a check fails if the server shuts down while it runs.

If the retry fails too, search the server log for `call failed`, where `status` is your inference provider's answer. Confirm that the server's inference credential can call `claude-haiku-5-5` and that the provider's requirements are met. When the tooltip on a **Failed** label says that the server's setup stopped the check, the server log has the reason.